One batch in the Claude API's Message Batches API can hold up to 100,000 requests or 256 MB. The first number caps how many Messages API requests go into a single asynchronous submission, and the second caps its size. A workload has to stay within both numbers to be sent as one batch. Anything larger is divided across several batches.